# Design note: handling responses from Update Workspace Member (Claude API)

**Context.** Our internal admin tool lets a team lead change a colleague's role in a workspace. It calls the Update Workspace Member endpoint of the Claude API, a POST to `/v1/organizations/workspaces/{workspace_id}/members/{user_id}`. This note sets out how the tool treats each kind of response.

**Success.** The endpoint returns a `WorkspaceMember` object. An example 200 body contains `"type": "workspace_member"`, a `user_id` of `user_01WxYzAbCdEfGhJkMnPqRsTu`, a `workspace_id` of `wrkspc_01AbCdEfGhJkLmNpQrStUvWx` and a `workspace_role` of `workspace_admin`. The tool displays the `workspace_role` from the response as confirmation of the change.

**Endpoint-specific failures.** Two named codes exist for this endpoint, and each arrives as the value of `error.details.error_code` in the response body. The code `workspace_member_limit_exceeded` comes with HTTP status 400. The code `sandbox_egress_restricted` comes with HTTP status 403. The tool branches on the code and logs it next to the status.

**General failures.** Like any method of the Claude API, this one can also return the general HTTP errors. The tool needs a fallback branch for them, because the two named codes do not cover every failed call.

The branching, given a saved response body and its status:

```bash
code=$(jq -r '.error.details.error_code // empty' response.json)
case "$code" in
  workspace_member_limit_exceeded) echo "400: $code" ;;
  sandbox_egress_restricted)       echo "403: $code" ;;
  *)                               echo "other error, status $status" ;;
esac
```

**Decision.** We match on `error.details.error_code` first and use the status as supporting detail in logs. This block runs only when the status is not 200.